An engineer runs a nightly agent that updates dependencies across a logistics company's repositories. Traces show Claude Fable 5.1 requesting unrelated file reads one turn at a time, and her manager asks whether the resulting patches can still be trusted.

The pattern does not harm them. When Claude Fable 5.1 issues independent tool calls one per turn in an agent loop on the Claude API, answer quality isn't affected. The price is efficiency: every extra turn uses tokens, adds a round trip between the application and the API, and takes wall-clock time. The engineer can treat it as a cost and latency issue.

To cut the extra turns, she adds a short instruction at the end of each request that returns tool results: "First privately list what you need next; then request every item that doesn't depend on another's result in this one response."